**Q: I assume that if Westlaw comes back nearly empty on our local privilege-log rule, the privilege-log-review skill just has Claude search the web or go from memory. Is that how it works?**

No. The privilege-log-review skill in the litigation-legal plugin of Anthropic's claude-for-legal repository forbids that under a rule called "No silent supplement." When the configured legal research tool (Westlaw, CourtListener, Trellis, Descrybe or a firm platform) returns few or no results for the forum's rule, waiver doctrine or local variant, Claude is instructed to report what it found and stop. It may not fill the gap from web search or model knowledge without asking first. The skill gives its reason directly: "A lawyer decides whether to accept lower-confidence sources; the skill does not decide for them."